Something looks inconsistent to the developer of a hiking-map tile generator. His Claude agent cannot open `/data/elevation` with its file-reading tool, yet it can list the same folder from a shell command. A colleague suggests an old option that lifted path limits altogether.

Both behaviours are expected in a self-hosted Claude Managed Agents sandbox. `AgentToolContext` confines five file tools (`read`, `write`, `edit`, `glob` and `grep`) to the working directory plus the entries in `allowed_roots`. That confinement is a guardrail for the file tools only and does not constrain `bash`.

To let the file tools reach the elevation data, add `/data/elevation` to `allowed_roots`, also spelled `allowedRoots` or `AllowedRoots` depending on the SDK. The colleague's suggestion fails: the old `unrestricted_paths` option is no longer accepted, and passing it raises. Leaving a folder out of `allowed_roots` does not hide it from shell commands.